A bike-rental developer's agent asked for the number of free bikes at a station. His Python function returned the count, but the agent is still waiting, because nothing has told it the answer.

A Claude Managed Agents session gets the output of a custom tool, meaning one your own code runs, through a `user.custom_tool_result` event. He sends it with the Python SDK:

```python
client.beta.sessions.events.send(
    session.id,
    events=[
        {
            "type": "user.custom_tool_result",
            "custom_tool_use_id": call.id,
            "content": [{"type": "text", "text": output}],
        }
    ],
    betas=BETAS,
)
```

`call` is the `agent.custom_tool_use` event that requested the tool, and its ID in `custom_tool_use_id` ties the result to that request. `output` is his function's result as text, and `BETAS` is his list of beta names. He sends this after `session.status_idle` reports `requires_action`, and the request starts the session's next turn.